**The `simple_classify` prompt template**

The prompt template of the simple classifier in the Claude Cookbook classification guide places the category definitions in `<categories>` tags and the support ticket in `<ticket>` tags so that Claude can parse each easily. Its last line asks for only the label. Python's `.replace()` fills the `{{categories}}` and `{{ticket}}` placeholders; `categories` is the XML string of definitions and `X` is the ticket text.

```python
prompt = (
    textwrap.dedent("""
    You will classify a customer support ticket into one of the following categories:
    <categories>
    {{categories}}
    </categories>
    Here is the customer support ticket:
    <ticket>
    {{ticket}}
    </ticket>
    Respond with just the label of the category between category tags.
    """)
    .replace("{{categories}}", categories)
    .replace("{{ticket}}", X)
)
```